An experimental or misconfigured channel should not be able to write to production repos by accident. In an @Claude setup, that outcome is prevented by keeping write permissions on their own identity profile, bound only to the channels meant to push or merge, while a read-only profile is bound at org scope. Limiting blast radius in this way is the stated rationale for the split in `config-guide`, the configuration reference skill in Anthropic's claude-tag-troubleshoot Claude Code plugin.